**Q: Are organization-level webhooks in the Claude API generally available? Is any kind of organization excluded?**

Organization webhook endpoints, meaning webhook endpoints that belong to the organization instead of one of its workspaces, are in beta. One group is excluded: an organization with HIPAA readiness enabled cannot use them.

For other organizations, two requirements apply to a call such as `POST /v1/organizations/webhooks/{webhook_endpoint_id}`. Anthropic has to turn the feature on for that particular organization, and each request has to include the header `anthropic-beta: webhooks-2026-10-07`. If either one is missing, the Claude API returns `404`.